The director of a teaching and learning center wanted data from the university's Claude accounts and asked the campus help desk to switch it on. The help desk had not enabled anything and didn't know whom to ask. For Claude for Education, the route runs through one role and one contact. Primary Owner Data Exports, Audit Log, and Thumbs Feedback are all disabled by default. Anthropic recognizes that universities may have legitimate needs to access data, and in those situations the university's designated Primary Owner, who manages the Claude for Education accounts and their data, has to contact Anthropic support to request and enable access. So the director should take the request to the Primary Owner, and the Primary Owner then reaches out to Anthropic support.